# Design Note: Reviewing a Managed Agents Run When the Advice Is Unreadable

A Claude Managed Agents advisor (beta `managed-agents-2026-04-01`) is a stronger model consulted by the working model mid-turn. Whether a client can read the advice depends on the advisor model: where Anthropic's policy withholds its output, the delivery event carries `[{"type": "redacted"}]` placeholder blocks in place of text.

A review tool should not treat redaction as a failed consultation. In the Claude Cookbook advisor run published July 23, 2026 (advisor shown as `claude-opus-5`, with the notebook's worker defaulting to `claude-sonnet-5-5`), the delivery was redacted for the client. The working model still said it had applied the advisor's feedback to its refunds API design, consulted once, and stopped with `stop_reason=end_turn`.

The tool can rely on the event log for two other kinds of evidence.

- **Consultations that occurred.** Every `session.thread_created` event with `agent_name` equal to `anthropic.advisor` yields a `session_thread_id`. After retrieving a thread, confirm it through `thread.agent.type == "advisor"`, which separates platform advisors from ordinary child threads more dependably than a name does.
- **The delivered file.** Each `agent.tool_use` event named `write` includes `file_path` and `content` in its input. An agent may revise a file, so the final matching write is the one to keep.

One pass in Python gathers both, given `client = anthropic.Anthropic()` and a created `session`:

```python
BETAS = ["managed-agents-2026-04-01"]

advisor_thread_ids, design = [], ""
for ev in client.beta.sessions.events.list(session.id, limit=1000, betas=BETAS):
    if ev.type == "session.thread_created" and ev.agent_name == "anthropic.advisor":
        advisor_thread_ids.append(ev.session_thread_id)
    elif (
        ev.type == "agent.tool_use"
        and ev.name == "write"
        and ev.input.get("file_path", "").endswith("design.md")
    ):
        design = ev.input["content"]

for thread_id in advisor_thread_ids:
    thread = client.beta.sessions.threads.retrieve(thread_id, session_id=session.id, betas=BETAS)
    print(thread.id, thread.agent.type == "advisor")
```